**Four mistaken beliefs about Claude Managed Agents sessions**

Claude Managed Agents is a beta feature, and raw HTTP requests to it carry the header `anthropic-beta: managed-agents-2026-04-01`. Developers who write their own client for it can easily make the four wrong assumptions below.

*"A tool under the `auto` permission policy never stops to ask."* It can. A tool call's event shows `"evaluated_permission": "ask"` in two situations: the policy is `always_ask`, or the policy is `auto` and it reached no determination. In both cases the call waits for the client's answer, so a client for an agent that uses `auto` still needs code for paused calls.

*"Approving a custom tool call makes it run."* A custom tool is one that the developer defines on the agent and executes in their own code. Sending `user.tool_confirmation` with `result` set to `allow` only approves the paused `agent.custom_tool_use` call. The client must still run the tool and then send a second event, `user.custom_tool_result`, carrying the output.

*"`requires_action` means the work has ended."* The agent is not finished at that point. The session is waiting on the client, which owes either a confirmation for a paused tool call or the result of a custom tool.

*"`stop_reason` is a string."* On the idle event it is an object. A plain turn streams `session.status_running`, then `agent.message` with the agent's text in `content` blocks, and then this event:

```
event: session.status_idle
data: {"type":"session.status_idle","id":"sevt_...","stop_reason":{"type":"end_turn"},"processed_at":"..."}
```

Code that compares `stop_reason` directly with `"end_turn"` will not match. The value to compare is the `type` field inside `stop_reason`.